**A Claude Desktop user says their bootstrap fetch from our Claude apps gateway is being turned away. How do I see why?**

Search the gateway's audit events, the single-line JSON records on stderr, for `desktop_bootstrap.denied`. The Claude apps gateway emits it when it rejects a Claude Desktop bootstrap fetch, and the event states one of three reasons:

- `not_configured`
- `policy_not_opted_in`
- `no_policy_matched`

This event also includes the user's identity, so you can find the record for the person who reported the problem. That sets it apart from `auth.denied` and `access.denied`, which carry no user identity.